**Standard retention or a special arrangement?**

Data that falls under no special arrangement is handled according to Anthropic's standard policies, one for commercial data retention and one for consumer data retention. Beyond that baseline, Claude API customers are offered a choice of three data handling arrangements, and coverage for each is listed by API feature in an eligibility table. Those three are HIPAA readiness, Enterprise Frontier Safeguards (EFS ZDR, which is in beta), and legacy zero data retention (Legacy ZDR).